Hana Okafor maintains a recipe-search connector that went live in the Claude directory last month. She has since rewritten two of its tools and started drafting a fresh submission, assuming Anthropic must approve the whole thing again.

She can discard the draft. A developer who owns a published listing doesn't resubmit to Anthropic to change a listed MCP server's tools, and the same is true of a listed plugin's files. Hana deploys the rewritten tools to her server. For upkeep of the listing itself she returns to the developer portal she originally submitted from, at claude.ai/directory/manage.

One piece still passes through review. The tool names displayed on her directory listing count as listing details, so if the rewrite renamed a tool, she updates that name with a listing edit, which a reviewer approves.